Priya has managed the same warehouse for nine years, and her prompts to Claude are full of shorthand. She asked it to "fix the Friday handoff doc for bay 4," and the reply showed it had no idea what the handoff was or why bay 4 mattered. She isn't sure how much explaining is enough.

Anthropic suggests a simple test for context in a Claude prompt: pretend the instructions are going to someone with no background knowledge of the request. Priya can picture a temp worker on their first morning. That person would need to hear that the handoff is a note from day shift to night shift, that bay 4 handles returns, and what is wrong with the current note. Whatever that newcomer would need belongs in the prompt, since a prompt for Claude should carry as much context as possible.